Writing her first request to let a build pipeline obtain Claude API tokens, Mei wants to know the smallest body she can send. For Create Federation Rule (`POST /v1/organizations/federation_rules`), which binds an external OIDC identity to a target, five fields are always required: `issuer_id`, `match`, `name`, `oauth_scope` and `target`. She also needs `workspace_id`, unless she sets `applies_to_all_workspaces` to true.

```json
{
  "issuer_id": "fdis_01SDCCSbTxrXDpWc1phhtcfK",
  "match": {"subject_prefix": "repo:my-org/my-repo:ref:refs/heads/main"},
  "name": "prod-deploy-pipeline",
  "oauth_scope": "workspace:developer",
  "target": {
    "type": "service_account",
    "service_account_id": "svac_01SDCCSbTxrXDpWc1phhtcfK"
  },
  "workspace_id": "wrkspc_01AbCdEfGhJkLmNpQrStUvWx"
}
```

The optional fields are `applies_to_all_workspaces`, `token_lifetime_seconds`, `attributes` and `description`, which takes free text up to 2000 characters. Mei omits `attributes`, since it is not yet supported and any non-empty value gets a 400. The request needs an OAuth token with the `org:admin` scope.